Two project managers at a logistics company on the Claude Enterprise plan wrote status-report instructions for Claude. Lena uploaded hers in claude.ai without trouble. Yusuf, in the same organization, sees no upload choice at all.

They are uploading custom skills, folders with a `SKILL.md` file that Claude loads for matching tasks. Lena's success suggests the organization-wide requirements are met: skills are turned on, and the **User-created skills** or **Members can create plugins** toggle is on. Enterprise has one more condition that applies per person. A member who has custom roles can upload a skill only if at least one of those roles includes **Create skills**.

Yusuf holds two custom roles and neither includes it, so the upload choice is missing for him. He should ask an Owner to change the setting so that one of his roles includes **Create skills**.